**Packaging financial findings for an audience with Claude**

Once the data has been gathered and interpreted, the findings need a form that colleagues, committees or clients can act on. Claude can produce several such outputs on request: an investment memo, a presentation, a financial model or an interactive dashboard. Asking for one of these marks the Create phase, the third and final step in the Retrieve, Analyze, Create approach to financial analysis with Claude.